Consulting firms and systems integrators that want Claude customers to find and connect with them can do so by appearing in the Claude Marketplace, which Anthropic launched on September 23, 2026. For these service providers, Anthropic names one step for gaining that presence, which is joining the Claude Partner Network.